How many input tokens does a message come to on `claude-opus-5-6`? A C# program can ask the Claude API by supplying the model name and the messages, then reading a `long` from the reply. The inputs go into `MessageCountTokensParams`, the method is `client.Messages.CountTokens`, and the number is found in `InputTokens` on the `MessageTokensCount` that comes back.

```csharp
MessageTokensCount result = await client.Messages.CountTokens(new MessageCountTokensParams {
    Model = "claude-opus-5-6",
    Messages = [new UserMessageParam { Content = "Translate this paragraph into French." }],
});
Console.WriteLine(result.InputTokens);
```